**Where in the Claude Console is the setting that sends a workspace's sealed data to my own bucket? And what if the save gets rejected?**

It's on the workspace's Data retention page. For Enterprise Frontier Safeguards (EFS, beta) with a Google Cloud Storage bucket that has passed **Test setup**:

1. Select the **Enterprise Frontier Safeguards** card.
2. Select your bucket under **Sealed Safety Data storage**.
3. Save the workspace.

On Claude Models on Google Cloud (Anthropic managed), the save also requires a bucket under **Safety Case and Transcript storage**. Confirm that you're in the right Anthropic organization first, since you can't delete the storage destination once the workspace is saved with the bucket selected.

Should Anthropic refuse the bucket when you save, contact your Anthropic account team before you connect another bucket.